**Why Bundles survive when a channel's plugin list doesn't**

A Slack channel's own lists of plugins, skills, and channel managers can be deleted from Claude Tag by an API call even though the API never displays them. The same call drops the channel's stored settings and detaches its Bundles, while each Bundle and everything inside it continues to exist. That call is channel removal, made with the Remove Slack Channel endpoint of the beta Claude Tag API, which is open to Claude Enterprise organizations.